**Code review: answering questions about an earnings deck with the Anthropic Python SDK**

The pull request described a plan to extract the deck's text with PyPDF, paste it into a prompt, and send it to `claude-sonnet-5-5` through the Messages API. The reviewer asked for a different input path and proposed this version:

```python
import base64
from anthropic import Anthropic

client = Anthropic()

with open("deck.pdf", "rb") as pdf_file:
    base64_string = base64.b64encode(pdf_file.read()).decode("utf-8")

content = [
    {
        "type": "document",
        "source": {"type": "base64", "media_type": "application/pdf", "data": base64_string},
    },
    {"type": "text", "text": "What was y/y revenue growth for fiscal year 2023?"},
]

response = client.messages.create(
    model="claude-sonnet-5-5",
    max_tokens=8192,
    messages=[{"role": "user", "content": content}],
)
answer = "".join(block.text for block in response.content if block.type == "text")
```

**Comment 1: drop the PyPDF step.** Slide decks lean on charts and graphs, which often makes text extraction a poor fit, because the model has trouble getting at the information it needs. Claude's PDF support, which takes the PDF itself as input, can replace that step.

**Comment 2: mind the encoding.** The file is opened with `"rb"` so that it is read as raw bytes. `base64.b64encode` encodes those bytes, and `.decode("utf-8")` yields the string that goes into the `data` field.

**Comment 3: note the two `type` fields.** The outer block's type is `document`. Nested inside it, `source` has its own type, `base64`, next to `media_type` set to `application/pdf`. The question travels in a separate `text` block placed after the document, within the same user message.

**Comment 4: filter the response.** `response.content` holds blocks rather than one string. The last line selects only blocks whose `type` equals `"text"` and joins their `text` values into the plain answer.